Ahmed opened pull request 41 on GitHub by hand before lunch, and now its checks are red. He wants to point Claude at that exact pull request instead of describing it in chat.

In Claude Code v2.1.333 or later, both `/ship` and `/steward` accept a pull request's number or URL on GitHub and work on that pull request. From his local clone, Ahmed types one of these:

```
/ship 41
/steward 41
```

`/ship` reviews the change first, while `/steward` skips the review. Pasting the pull request's URL in place of `41` does the same job.

A watch, meaning Claude's continuing work on checks, comments, and conflicts, has two conditions. The pull request must be Ahmed's own, and its branch must be checked out. A teammate's pull request doesn't qualify for a watch.